Direct system attacks, accidents, information theft and malicious content are hazards to plan for when Claude operates a computer. Against attacks and accidents, the suggested measure is a dedicated container or virtual machine with minimal privileges. For theft, the advice is to avoid giving the model access to sensitive data, account logins being one example. Exposure to malicious content is reduced by restricting internet access to an allowlist of domains. Anthropic offers these as precautions to consider in the README of its Computer Use Demo, which treats computer use as a beta feature.